Nadia, a platform administrator, signs in successfully with the `mcp-publisher` CLI, yet her attempt to list the team's Model Context Protocol (MCP) server is refused: "You do not have permission to publish this server". She is puzzled, because the login had just worked.

In the MCP Registry, currently in preview, this error means that the authentication method doesn't match the namespace format of the server's name. The namespace is the prefix of the `name` value in `server.json`, such as `io.github.my-username/` in `io.github.my-username/weather`. With any authentication method, the Registry verifies that the publisher controls that namespace.

Nadia should compare how she logged in with how the server is named. After `mcp-publisher login github`, the name must start with `io.github.your-username/`. If she wants a custom domain as the prefix, DNS authentication is the method that enables it.